# Pull request description: manage the translation agent from files

**Summary.** This change moves our Claude Managed Agents (beta) setup out of the request handler and into version control.

**Problem.** The handler called `agents.create()` on every invocation, which left orphaned agents and added create latency. An agent has to exist before a session can start, but it is created once and then updated. Each update that changes it produces a new immutable version, and running sessions stay on the version they pinned.

**Changes**

1. The agent is now defined under `agents/translator/`, following the `agents/<agent-name>/` layout. `ant apply` from the `ant` CLI syncs it, together with our environment and skills, and records the ID in `claude-lock.json`. The handler loads that ID and calls `sessions.create()`.
2. The agent gains a `multiagent` setting so that it can coordinate subagents. Its shape is `{type: "multiagent_20261001", subagents: {...}, workflows: {type: "enabled"}}`, and the system prompt gains the line for runs that goes with it. Expect session threads and cross-posted tool confirmations.
3. Our shell scripts that call the API use the CLI's `--transform` option and `@file` inlining.

**Not included.** We did not set `model.inference_geo`, the agent field that pins where model inference runs for data residency. Anyone adding it later should know that it can be overridden per session and that roster uniformity applies.

**For reviewers.** From now on, edit the file and re-run `ant apply`. An update made outside the files makes the next `ant apply` refuse to run.